A piano tuning service's booking chat has the price sitting in a Python variable, `result`, and the developer can't see how Claude will connect that number to the lookup it asked for. The Claude API's client-side tool use pattern, where Claude requests a tool and the application runs it, links the two by ID.

Anthropic's example support chatbot, built on `claude-opus-5-6` with the Anthropic Python SDK, appends two messages in order. The first is an assistant message carrying Claude's response content, which includes the `tool_use` block. The second is a user-role message whose `content` list holds a `tool_result` block. Its `tool_use_id` repeats the `id` from the `tool_use` block, and its `content` is the result converted to a string.

```python
tool_use = response_message.content[-1]
messages.append({"role": "assistant", "content": response_message.content})
messages.append(
    {
        "role": "user",
        "content": [
            {
                "type": "tool_result",
                "tool_use_id": tool_use.id,
                "content": f"{result}",
            }
        ],
    }
)
```